**Default permission policy per toolset, Claude Managed Agents on Amazon Bedrock? A list would be ideal.**

In this beta, a toolset gets a default when you set no policy in its `default_config` field (`defaultConfig` in Java and PHP, `DefaultConfig` in C# and Go):

- **Agent toolset (the built-in tools) and MCP toolsets:** `auto`. A call can run without your approval, wait for it, or be denied.
- **Those same toolsets, where `auto` isn't available:** `always_ask`. Each call waits for your approval.
- **Memory toolset:** `always_allow`. The agent writes and deletes memories without your approval.

Both `auto` and `always_ask` can leave a call waiting, so an agent with default policies needs a client that answers confirmation requests.